**Downloading a file with a gcloud access token**

A gcloud access token, generated inline and sent in the `Authorization` header as a bearer token, authenticates the download shown here. The workspace ID is written into the URL path together with the project, and no workspace header is sent.

```bash
curl https://claude.googleapis.com/v1/projects/$ANTHROPIC_GOOGLE_CLOUD_PROJECT/locations/global/workspaces/$ANTHROPIC_GOOGLE_CLOUD_WORKSPACE_ID/invoke/v1/files/$FILE_ID/content \
    -H 'anthropic-version: 2026-10-21' \
    -H "Authorization: Bearer $(gcloud auth application-default print-access-token)"
```

The command retrieves the content of the File whose ID is in `$FILE_ID`. It is the Google Cloud (Anthropic managed) form of the Download File endpoint in Claude's beta Files API.